Dispatchers at a regional trucking firm use a route-notes assistant whose Claude traffic goes through Vertex AI. Asked where the money goes, its developer looks for an Anthropic spending report and cannot confirm that one includes the app.

Measured profiles come from the Usage and Cost Analytics API, which reports an organization's tokens and dollars. It requires a credential, and individual accounts have none. Its documentation also does not list Amazon Bedrock, Vertex AI or Microsoft Foundry traffic, so coverage should not be assumed.

With no credential, or with traffic on a cloud platform that the reports do not cover, the fallback is to estimate from the request-building code. Read it for prompt and tool size, inlined documents, loop depth, media, `max_tokens`, model and `effort`, `cache_control` breakpoints, batchable work and premium-billed parameters. Logged `usage` objects or the platform's own billing view add real numbers.